Folder scope and excluded folders are per-repository settings in Claude Security, a beta feature for Claude Enterprise accounts. For large repositories and monorepos, setting a folder scope and excluding folders that do not need coverage increases determinism and focuses Claude's attention. These settings do not wall off the rest of the code: Claude can still trace logic and pull context from the broader codebase as needed, and that includes the excluded folders.